Adoption and failures are both tracked for the shared workflows offered to Model Context Protocol (MCP) maintainers. The goal behind the tracking is that maintainers handle common tasks through those shared workflows, which should make resources easy to create, manage and remove. The tracking is done by the MCP Infrastructure Working Group, which lists maintainer use of shared workflows as one of its success criteria.